Transcripts in an Enterprise Frontier Safeguards (EFS) bucket expire after 28 days by default and then linger for 3 further days as noncurrent versions. Review summaries follow that schedule too, except when the review file lifetime `ReviewExpiryDays` is the smaller number. The value 28 is also the maximum, with 1 the minimum, and it should change only if Anthropic provides a different figure. In the CloudFormation template the setting is `TranscriptsExpiryDays`.